A support lead named Farid works at a software company on Claude's Enterprise plan, which linked Claude to its Microsoft services in early 2026. Claude sends email for him, but it can't post his shift summary in the team channel.

The likely cause is timing. The Teams write tools of Claude's Microsoft 365 connector launched in September 2026. If an organization added the connector before then, these tools may be blocked by default until the admin turns them on. On Team and Enterprise plans, the admin can set each Teams write tool separately, so Farid should ask about the one for channel posts. On or after December 9, 2026, write tools still blocked by default will be turned on and set to Needs approval, unless the admin has set them, or the whole connector, to Blocked.